When a car sells, a dealership's listing assistant should move its notes on that vehicle from `/inventory/` to `/sold/`. The current code copies the text into a new file and then removes the old one, which takes two calls.

The assistant runs on Claude Managed Agents and keeps its notes in a memory store (public beta), where each memory is a text file with a `path` and a `mem_...` ID. Renaming is a single `memories.update` call with a new `path`. In the Python SDK:

```python
client.beta.memory_stores.memories.update(
    mem.id,
    memory_store_id=store.id,
    path="/sold/blue_hatchback.md",  # rename
)
```

If another memory already occupies the target path, the rename returns `409` `memory_path_conflict_error`, the same error that `memories.create` gives for an occupied path. The SDK adds the `agent-memory-2026-07-22` beta header; do not also send `managed-agents-2026-04-01`, which causes a 400.